`Of...` fields are how the Anthropic Go SDK models unions, meaning parameters with several possible shapes, in Claude Managed Agents. The union is a struct, and the caller assigns a pointer to the field for the wanted variant. `OfAgentToolset20260401`, `OfAuto` (Go SDK 1.72.0+), `OfWebFetch`, `OfWebSearch`, `OfBetaManagedAgentsAgent` and `OfEnabled` all work this way. Go SDK 2.16.0 and earlier call the agent variant `OfBetaManagedAgentsAgents`.

```go
anthropic.BetaManagedAgentsAgentToolConfigParamsUnion{
    OfWebSearch: &anthropic.BetaManagedAgentsWebSearchToolConfigParams{Enabled: anthropic.Bool(false)},
}
```